`updated_at_gte` asks the Admin API for Claude Academy enrollments (members' course records) changed since a given time, but it gives no signal about removals. An enrollment drops off the list when, for example, its member leaves the organization or deletes their Claude Academy data, and the filtered query stays silent about that. Three other events might go unreturned as well: a member rejoining, an email address changing, or a course title changing. The endpoint is for Claude Enterprise organizations without HIPAA readiness enabled.